A finance team's in-house developer keeps getting requests for charts. His colleagues would rather type a question about the numbers and see a graph than wait for him to build a report each time.

One of the projects in Claude Quickstarts, the GitHub repository anthropics/claude-quickstarts, fits this case: the Financial Data Analyst. It is a financial data analyst powered by Claude, and it demonstrates how to pair Claude's capabilities with interactive data visualization so that financial data can be analyzed through chat. Like every quickstart in the collection, it is a foundation to build upon, so he can start from it with a Claude API key and adapt it to his team's needs.